**Questions and answers on choosing an MCP feature**

These answers follow `resources-and-prompts.md`, a reference in the `build-mcp-server` skill of the `mcp-server-dev` plugin, published in the anthropics/claude-plugins-official repository.

**What primitives can a Model Context Protocol (MCP) server expose?**
There are three. Claude decides when tools are called, which makes them model-controlled. The host application decides which resources enter context, so they are application-controlled. Prompts appear as slash commands or menu items and are user-controlled.

**Which feature fits which goal?**
The reference's decision table gives five pairings:
- Letting Claude fetch something on demand, with parameters, calls for a tool.
- Exposing browsable context such as files, docs or schemas calls for a resource.
- Exposing a dynamic family of things, such as `db://{table}`, calls for a resource template.
- Giving users a one-click workflow calls for a prompt.
- Asking the user something mid-tool calls for elicitation, which the skill covers in `elicitation.md`.

**Where does an operation with side effects belong?**
It belongs in a tool. The reference prefers a tool to a resource in that case, and also when the result depends on parameters Claude chooses or when Claude, not the host UI, should decide the moment to pull data in. A prompt is no alternative, because its handler only builds a message and has no side effects.

**Can a prompt take a number as an argument?**
No. Prompt arguments are strings only, which rules out numbers, booleans and objects. The handler does any conversion that is needed.

**Is a prompt limited to text output?**
No. It returns a `messages[]` array, which can carry embedded resources or images as well as text.